The certificate configuration behind Claude Code's API requests, such as a CA bundle supplied through `NODE_EXTRA_CA_CERTS` behind a TLS-inspecting proxy, covers another group of traffic too. The setup wizard's checks, model discovery, and the role-credential calls to STS and SSO all depend on it. Those are examples of the requests that Claude Code itself makes to AWS when it runs on Amazon Bedrock.